**Q: Our services haven't moved past the Claude 4 generation. Must we migrate to a 5.x model before trying thinking?**

No migration is needed if you use one of six Claude 4.x models. Thinking, the stable feature that lets Claude reason through a problem before answering, is supported on these IDs:

- `claude-opus-4-8`
- `claude-opus-4-7`
- `claude-opus-4-6`
- `claude-opus-4-5-20251101`
- `claude-sonnet-4-6`
- `claude-haiku-4-5-20251001`

That is four Opus models, one Sonnet model, and one Haiku model. Copy the IDs exactly, because two of them, the Opus 4.5 and Haiku 4.5 entries, end in a date suffix and the other four don't.